Opened in a browser, the collector address of a wedding-planning assistant works, because the web server in front of it forwards visitors to a regional host. Trace exports to that same address stopped right away.

The Claude API's OpenTelemetry export never follows such forwarding. The error "Redirect (status 3xx)" says that the endpoint redirected the delivery request, and a `3xx` redirect also makes the API disable the destination, the setting that holds the endpoint. Put the URL that the endpoint redirects to into the destination's **OTLP endpoint URL** in the Claude Console. A changed host means the header values must be entered again, and any **Traces endpoint URL** must get the same new host or be cleared. Click **Save**, confirm with **Send test**, then click **Enable**. Spans dropped while the destination was disabled aren't sent afterward.